**When HIPAA readiness is turned on**

An organization with HIPAA readiness enabled cannot have the Claude API keep its conversations on the server between turns. The API rejects most unsupported requests of this kind with a 400 error and the code `thread_unsupported_request`, and `error.details.unsupported`, when present, can hold `hipaa`. Sending the full conversation without `thread` avoids the error. The feature in question is message threads (`/v1/messages` with `thread`, in beta), which is not eligible for HIPAA, matching its ineligibility for zero data retention.